**What shape does Claude Code's `autoMode` setting take?**

*Fields, scope, default? Also, if both my user settings and our managed settings define `allow`, which one wins?*

`autoMode` customizes the auto mode classifier. It's an object with four arrays of rules written in prose, `environment`, `allow`, `soft_deny` and `hard_deny`, plus one Boolean, `classifyAllShell`.

Its scope is user or managed settings. Left unset, which is the default, the classifier relies on its built-in rules alone.

On your last question, neither side wins. When user and managed settings both set the same array, Claude Code concatenates their entries, so rules from both are included. Include `"$defaults"` in any array you set if you want your rules added to the built-in ones.